An advisor in Claude Managed Agents (beta) is a model that the agent consults mid-turn. On the `multiagent_20261001` type it is configured inside the `multiagent` block, where `...` stands for the advisor model:

```text
multiagent: {
  "type": "multiagent_20261001",
  "advisor": {"type": "enabled", "model": ...}
}
```

That member is the only place for it on this type. A `{"type": "advisor"}` entry never goes in the roster, `subagents.predefined_agents`. Advisor models are not available on Amazon Bedrock.